A restaurant group's general manager is considering an agent that acts on its own, and he asks what stops it from doing something he never requested and whether he can clear what it has learned about him. In Claude Duet, Anthropic's proactive agent for work, a separate safety system called a classifier runs before important actions. It checks that the action Claude Duet is about to take is in line with what the user asked for. Anthropic said in December 2026 that this is the same safeguard that protects Claude and Claude Code. The manager also has controls of his own. He can delete his Claude Duet history or reset what it remembers, and Claude Duet asks before it learns his writing style.